Supersei, as its Claude marketplace listing describes it, is "a sales CRM for teams that live on WhatsApp and the phone." Its connector, Supersei CRM, lets Claude both read and run a user's Supersei workspace. Claude does this on the user's behalf and acts as that user, holding exactly the permissions the user holds in Supersei.